Subtitle alignment for a full film is slow, so a captioning product's backend replies "not done yet" to every `align_subtitles` call. The reply works for some calls and fails for others with a Claude Messages API 400 error: ``a `tool_result` for a call made by a program``.

The caller decides it. A direct call from Claude to a custom tool can be async and can take a result with `status: "running"`. A call made by code that Claude wrote, known as programmatic tool calling, can't be async.

For the call that failed, send a final result in place of the running one. To avoid the error with a slow tool, set this field on the tool's definition:

```json
"allowed_callers": ["direct"]
```

Leaving `allowed_callers` out works as well. Claude then calls the tool directly. A request with a running result also needs the wait tool in `tools`.